**Researching and planning before changes**

Researching first and presenting a plan before anything is changed is called plan mode. In the Claude Agent SDK for TypeScript, two tools control the transition. The way in is `EnterPlanMode`, whose input (`EnterPlanModeInput`) carries no fields:

```json
{}
```

The way out is `ExitPlanMode`, which leaves plan mode and whose input type has no required fields.